**Typing the claims of a Claude Managed Agents grant as a struct. Which fields must be optional?**

Make the three customer-set claims optional, because a workload authorization grant (the agent-identifying JWT, in beta and available by request) might arrive without any of them:

- `nickname` is the agent's name, truncated to 64 characters, and it might be absent.
- `scope` is the scope configured on the customer's credential, if there is one.
- `aud_tenant` is your own identifier for the customer's account, such as `acme-prod`, and appears if the credential includes one.

Optional in the struct doesn't always mean optional in your checks. If your server uses `aud_tenant`, reject a grant that lacks it. Don't use `nickname` for authorization.